A developer who wants programmatic usage and cost data on Claude Platform on AWS should skip the endpoints `/v1/organizations/usage_report/messages` and `/v1/organizations/cost_report`. Those two make up the legacy Usage and Cost API. The names are close, so the distinction matters: on Claude Platform on AWS, the correct choice is the beta API called the Usage and Cost Analytics API.